Any one step of Anthropic's clinical trial protocol workflow is meant to be able to run on its own. For input it looks solely to the files saved in the `waypoints/` directory, so what was said earlier in the conversation is not needed. One execution is supposed to yield the step's full output. These design goals for subskills, the per-step instruction files, are grouped under the name Step Independence in the clinical-trial-protocol-skill of anthropics/life-sciences.